**Tool calls that run with no prompt or classifier review**

A managed MCP tool can be called in Claude Desktop on a third-party (3P) deployment without the user approving it and without Auto mode's safety classifier reviewing it. Both safeguards apply only to Claude's own calls, so code that a plugin runs inside Claude Code, called a mod, falls outside them. Tools at `"allow"` and tools missing from `toolPolicy` are exposed to this. Either `"ask"` or `"blocked"` on the `managedMcpServers` entry stops a mod's own calls.

```json
"toolPolicy": { "placeholder_tool_name": "ask" }
```